**Decision guide: SigV4 or an API key on Claude Platform on AWS**

Claude Platform on AWS, the Anthropic-operated service reached through an AWS account, accepts two kinds of authentication. One is AWS IAM with Signature Version 4 (SigV4) request signing. The other is an API key. The base URL and request format are identical for both, so the choice concerns credentials and permissions.

**Choose SigV4 when you want calls to fit your AWS controls.** It is the primary, enterprise-native method, and it works with existing IAM policies, roles and auditing. Configure credentials in a way that your SDK supports. The AWS default credential provider chain includes:

- the variables `AWS_ACCESS_KEY_ID`, `AWS_SECRET_ACCESS_KEY` and `AWS_SESSION_TOKEN`
- the shared credentials file, `~/.aws/credentials`
- the shared config file, `~/.aws/config`, including SSO and `credential_process`
- web identity through `AWS_WEB_IDENTITY_TOKEN_FILE` and `AWS_ROLE_ARN`, for IRSA and GitHub Actions
- ECS container credentials
- the EC2 instance metadata service (IMDS)

Running `aws sts get-caller-identity` shows whether the credentials are working.

**Choose an API key for simpler paths,** such as local development and scripts. Create it in the AWS Console under **Claude Platform on AWS → API keys** by clicking **Generate a key**. A key made in the standard Claude Console at platform.claude.com is for first-party API access and does not work with this endpoint. Supply the key through `ANTHROPIC_AWS_API_KEY`, or pass it at client creation (`api_key` in Python, `apiKey` in TypeScript).

**An API key requires more permissions than SigV4.** A principal that uses a key needs everything a SigV4 principal needs, including `sts:GetWebIdentityToken` and `sts:TagGetWebIdentityToken`. It also needs `aws-external-anthropic:CallWithBearerToken`.